**A tool call failed through our Claude Enterprise MCP tunnel and I'm about to start on certificates. Anything I should rule out earlier?**

Start with the tunnel client's connection to Anthropic, which is the first point of failure. The TLS handshake comes second and the proxy's routing to your MCP server third.

How you check the connection depends on the deployment:

- **Helm:** check that each pod is Ready. A pod needs at least one connection to reach that state.
- **Docker Compose:** run the `doctor` command from the troubleshooting case "The tunnel client never connects," then follow the case for the result you get. That includes a pass, which has its own case to follow.

Installs done with Argo CD or `kubectl apply` use the Helm instructions wherever the tool has none of its own.